A copyright attorney set up the ip-legal plugin from Anthropic's claude-for-legal repository while employed by a company, then left to take on several clients of his own. He tries `/ip-legal:matter-workspace` to open a separate file for each client and gets an explanation in place of a new folder.

That response is by design. The matter-workspace skill has Claude read the `## Matter workspaces` section of the practice-level CLAUDE.md. When `Enabled` is `✗` there, the skill tells Claude not to run and also not to error, because the disabled state is the expected one for in-house users. Claude is to explain that workspaces are off and that the plugin works from practice-level context automatically. For someone who actually works across multiple clients, as this attorney now does, it suggests re-running the setup interview and selecting a private-practice setting:

```
/ip-legal:cold-start-interview --redo
```